In a renovation company's Slack channel, Claude sometimes chimes in on staff messages that never mentioned it, yet it passes over a subcontractor's unaddressed questions. The subcontractor is a Slack guest. The site coordinator would like Claude to speak only when called on.

The control is the channel's **Respond automatically** setting in Claude Tag. It's on by default and works the same with a guest present under the **Channel only** guest setting, which takes effect on the **New** Claude Tag version. While it's on, workspace members' messages reach Claude without a mention, and Claude may answer some of them. A guest's messages that don't mention Claude, outside threads Claude is part of, arrive only as context, not as requests.

With **Respond automatically** turned off for that channel, Claude replies only to @-mentions and in threads it's already part of.